# Style Guide: Presenting Evidence From `/claude-api hillclimb`

These conventions apply to the short text report written when a hill-climb on a Claude-powered app ends. That report is a companion to `report.html`, which holds the per-case detail.

**Tables.** Use one row per round. Include the change in one line, the train score, the test score, and each guardrail column with its baseline ratio. Add a sentence whenever train and test diverge across rounds, since that trajectory shows whether tuning is generalizing.

**Emphasis.** Reserve flags for deltas that clear noise. Grey out or suppress the others so that the eye goes to what moved.

**Failure counts.** Break the zeros apart when their causes are mixed. The numbers below are illustrative.

- Avoid: "20 cases failed."
- Prefer: "20 cases failed: 3 refusals, 4 harness or serving errors, 2 timeouts, 11 genuine capability misses."

**Examples.** Include two or three before/after transcript pairs. A pair is one prompt shown under baseline and under the winning version, side by side. Select cases that illustrate the behavior the changes were aimed at.

**Next steps.** Offer them unprompted and make each one a concrete lever.

- Avoid: "There may be room for further tuning."
- Prefer: "`effort=medium` looked promising on latency but I didn't re-tune the prompt for it; the `summarize` tool description is still vague; judge could move to `claude-sonnet-5-6`."

Add to the same list any idea that seemed to require a larger change than the agreed target allowed.